**Why a role already has scheduled routines or access to a computer**

A Claude Enterprise admin may find that a custom role lets members schedule routines or reach their computer's files, apps, and browser, although nobody selected that. When the organization has the matching feature enabled, roles containing Claude in Chrome, Cowork, Chat, Chat and Cowork unified, or Claude Code receive it so that existing access is preserved. The "All generally available" and "All capabilities" options also bring in both features. The capabilities are Routines (renamed Scheduled tasks) and Computer access, and the place to disable them is Remote sessions on the role's Capabilities tab.